Dmitri administers Claude API access for a university lab with separate projects. One script uses a credential that can act on several Workspaces, and he needs its requests to land in the right one. Another script uses a credential that belongs to a single Workspace.

For the first script, the answer is the optional `anthropic-workspace-id` header on the Messages API endpoint `POST /v1/messages`. It selects the Workspace for that request, and its value is a Workspace ID:

```
anthropic-workspace-id: wrkspc_011CZkZaBF1tNoB5wlCeusgy
```

Only credentials that can act on more than one Workspace need this header. The second script may omit it, since its credential already belongs to a specific Workspace. If Dmitri copies the header into that script anyway, the ID that he sends must match the Workspace that the credential belongs to.